Scheme, host and port, with nothing after them, is the address format that the Claude Enterprise MCP tunnel proxy expects for each destination: `scheme://host:port`. If a server URL includes a path, that path must be left off. Every such address is paired with a route name, and the resulting name-to-address map is the value of `routes` in the `mcp-proxy` configuration. No default exists for this field, and the configuration requires it.